# What outranks `managed-settings.json`

`managed-settings.json`, Claude Code's managed settings file, is outranked by a managed-preferences plist on macOS and by an HKLM policy on Windows. The remote managed settings served by a Claude apps gateway rank above both of those. Claude Code reads `parentSettingsBehavior` only from the selected source, so machines that sign in to the gateway also need that key set in the gateway policy's `cli` or `code` block.